**Who decides whether an MCP call becomes a task**

A Model Context Protocol (MCP) client that supports the Tasks extension may get a finished result from one `tools/call` request and a task handle from the next. The client sets no flag on the request to pick between them and does no warmup for individual tools. Its part is to opt in via the extension capability and to be ready for either shape, because the server decides request by request. For this reason MCP Tasks is described as server-directed.